The CloudFormation stack for Enterprise Frontier Safeguards (beta) customer-owned storage on Amazon S3 deploys in two steps from an empty folder where you saved the setup file. First, check that this command shows your bucket's AWS account:

```bash
aws sts get-caller-identity
```

Second, in the same terminal, run the deploy command from the Claude Console's **Connect storage** dialog exactly as shown. Keep the stack name `anthropic-storage-<RoleDigest>`, because the template refuses any other. `RoleDigest` is a 20-character value that the command already contains.